**Q: Which apps were in the launch list for Claude's interactive connectors?**

Nine tools were named in Anthropic's announcement of January 26, 2026 as usable directly in Claude: Amplitude, Asana, Box, Canva, Clay, Figma, Hex, monday.com and Slack (from Salesforce). Each is an interactive connector, meaning that the tool opens inside the Claude conversation so you can work with it there. The connectors are built on MCP Apps, an extension to the Model Context Protocol (MCP). Salesforce itself was mentioned separately as "Coming soon," so it was not one of the nine tools listed as usable on that date.